A contract negotiation has finally been signed, and Aiko, a lawyer at a large firm, wants it out of her working list. She hesitates, fearing that ending the engagement in her tool will erase its record.

Closing does not erase anything in the ai-governance-legal plugin from Anthropic's claude-for-legal repository. Its matter-workspace skill archives a matter, identified by its short name or slug, with this subcommand:

```
/ai-governance-legal:matter-workspace close acme-msa-2026
```

The subcommand logs the close date in the matter's `history.md`, its dated log, and moves `matters/<slug>/` to `matters/_archived/<slug>/`. It never deletes. The skill's stated reason is that closed matters remain readable for retention and conflicts purposes. If the closed matter was the active one, the `Active matter:` line in the practice-level CLAUDE.md is set to `none — practice-level context only`.